`SDKERR_WRONG_USAGE` is a value that Zoom Windows Meeting SDK methods return when they are called at the wrong time or with insufficient permissions, according to the Zoom plugin's guide, which is partner-built and lives in Anthropic's knowledge-work-plugins repository. The guide recommends checking the method's documentation for prerequisites, verifying that the app is in the correct meeting state, and checking whether it is host or co-host where the method requires that.